Six of the eight Skills API operations on Claude Platform cannot be addressed until the caller has a skill ID to put in place of `{id}`. That covers getting or deleting a skill and all four operations on versions. What can be called with no path parameter at all? Only the two operations on the fixed path `/v1/skills`. Sent with `POST`, the request is Create Skill, and sent with `GET`, it is List Skills.